Around a tool call in Claude Code, Ory's plugin acts at three moments: beforehand (PreToolUse), afterward (PostToolUse), and after a failure (PostToolUseFailure). It also acts at the opening and close of a session through SessionStart and SessionEnd, and through PermissionRequest at the point where Claude asks for permission. These six event hooks are part of the Ory Agent Plugin, listed in the Claude plugin marketplace.